The Cube Solver plugin for Claude, which helps solve a mixed-up 3x3 puzzle cube, includes two components according to its Claude marketplace listing. One is a connector called Pagespool for Dikcube, and it connects to api.pagespool.com. The other is a skill named cube-solver, meant for cases where a person has a mixed-up cube and wants to get it solved.